The Compliance API's List projects endpoint gives each claude.ai project's ID in `id`, ready for the beta project tag endpoints. Its listing is complete: deleted classic projects and projects that nobody has used are included. Calling it requires the Compliance API turned on and the `read:compliance_user_data` scope. A key with that scope can read every chat, file, and project in the organization, so the scope belongs on a separate key and not on the one that sets project tags.